The `auth` field of a vault credential request (`Auth` in the C# and Go SDKs) can cause a rejection when the request comes from a `limited` Claude Managed Agents sandbox (beta, header `managed-agents-2026-04-01`). If the request fails because of what it sets there, the Claude API returns 403 with a message starting `Requests sent from a sandbox with restricted network access are not allowed to set`. The call should be moved out of the sandbox.